Priya, a developer on an internal tools team, wants a dashboard tile showing which colleagues asked for a particular connector. Before writing the parser, she needs the outer shape of the reply.

The List Connector Request Requesters endpoint of the Claude API, `GET /v1/organizations/connector_requests/{directory_connector_id}/requesters`, answers a successful call with HTTP 200 and a JSON object that has two top-level fields. `data` is an array of requester entries, one per request and newest first. `next_page` is a pagination token, either a string or null. Her parser loops over `data` and keeps `next_page` for fetching more.

The endpoint belongs to the Connectors API, a beta for Claude Enterprise organizations only. Claude Platform (Claude Console) organizations and those with HIPAA readiness enabled cannot use it. Priya sends `anthropic-beta: ce-connectors-2026-09-16` on every call, since omitting it returns `404`, and uses an Admin API key with the `read:connectors` scope.